The IT administrator who manages a firm's Google Drive is asked to connect it to a regulation-tracking agent. He wants to know which component gets the connection, and whether the piece that ranks items by importance can reach the internet.

In Reg Monitor, from Anthropic's claude-for-legal repository, the middle of three isolation tiers holds the `materiality-filter` worker and the orchestrator, which coordinates the workers. This tier does not touch untrusted documents such as feed content. Its tools are `Read`, `Grep`, `Glob` and `Agent`. The gdrive connector is available to the orchestrator only.

`materiality-filter`, the ranking piece, has no MCP and no web access. It is pure computation over two inputs: the JSON returned by `feed-reader`, the worker that reads the feeds, and the regulatory-legal configuration on disk.